**The numbers 20, 24 and 16 in a request with strict tools**

Sixteen is the most parameters using `anyOf` or a type array that a single Messages API request can carry in its strict tools, and nullable Python fields like `str | None` are what generate them. Twenty-four is the ceiling on optional parameters, and twenty is the ceiling on tools with `strict: true`. The totals add up over the whole request, so a tool that is small on its own still contributes to each count. These were the limits of strict tool use as of October 2026.